**Surely the PHP runner hands me its generated tool result so I can tack an extra field on? I want `cache_control` there.**

It doesn't. The beta tool runner in Anthropic's PHP SDK has no callback for mutating the `tool_result` block it generates. To add `cache_control` for prompt caching, run the tool yourself for each `BetaToolUseBlock` (Claude's request to call a tool) and build the result array, linking it to the call with `$block->id`:

```php
foreach ($message->content as $block) {
    if ($block instanceof \Anthropic\Beta\Messages\BetaToolUseBlock) {
        $toolResults[] = [
            'type' => 'tool_result',
            'tool_use_id' => $block->id,
            'content' => $searchDocuments->run($block->input),
            'cache_control' => ['type' => 'ephemeral'],
        ];
    }
}
```

Then send the assistant message and these results through `$runner->pushMessages()`, which skips the runner's automatic append for that turn.